**Worked example: one consulting agreement through four Propper skills**

Suppose a small software firm hires a consultant and uses Propper, the e-signature plugin in the Claude marketplace. Four of the plugin's skills apply at different points.

**Getting a draft.** The firm has no template, so it uses `agreement-starter-pack`, which installs a library of ready-to-use agreement templates. A consulting agreement is among them. The same library also has a contractor agreement, mutual and one-way NDAs (non-disclosure agreements), an SOW (statement of work), an MSA (master services agreement), an offer letter, a waiver and a settlement release.

**Checking the returned draft.** The consultant sends back an edited copy, which leaves two versions of the same agreement. The `compare-contract-versions` skill reports exactly what changed between them. Its report covers clauses that were added, removed or reworded, any altered amounts, dates or party names, and sections that were renumbered.

**Preparing to send.** Before the agreement goes out, `agreement-workflows` supplies the shared vocabulary, including recipient roles and signing order. It also holds the confirmation wording required before anything that emails a signer or destroys data. Emailing the consultant for a signature falls under that requirement.

**Moving signing into the firm's product.** If the firm later wants people to sign within its own software, `embed-signing-in-your-app` helps build that. It covers authenticating against the API, creating an agreement and placing fields from code, and letting a user sign inside the application's own UI instead of leaving for email.